The file `crm-sample-validation.md` is a reference inside the phone skill of the Zoom plugin, a partner-built Claude plugin kept in the anthropics/knowledge-work-plugins GitHub repository. Its full path is `partner-built/zoom-plugin/skills/phone/references/crm-sample-validation.md`. It reviews Zoom's CRM sample app, hosted at https://github.com/zoom/CRM-Sample, and records the architecture patterns worth adopting, the environment keys observed, the app's lifecycle, and the contradictions and drift issues it found, followed by guidance on how to use the sample.